On a Business or Enterprise Zoom account, Zoom Mail has to be turned on before an integration can use it, while a Pro account already has it by default. Beyond that setting, a developer needs a Zoom Workplace plan at the Pro, Standard Pro, Business or Enterprise level, plus an OAuth app that carries mail scopes. These conditions form the prerequisites list in `zmail-sdk.md`, the Zoom Mail Integration reference of the Zoom plugin for Claude in Anthropic's knowledge-work-plugins repository.